**Does the routing-style list of machining steps in a claude-for-manufacturing geometry estimate come with hours on it?**

No, the estimate carries no hours. The required `operations` list is the plant's proposed way to make the part. It is confirmed at Gate 3, where the estimator rules on the draft, and only then derived into hours, which the `quote-build` skill does.

Each operation has `op_seq`, `description`, `machine_class`, `setup_seq` (null for an operation off the machine), `features` (which feature rows it cuts), a boolean `outside_process`, `assumptions` (a list of strings) and `source_ref`.